Someone who wants to design a Framer website, change it later and publish it can do all three from a conversation with Claude. The plugin that makes this possible is named Framer. It appears among the plugins in the Claude marketplace on claude.com, where its listing carries an "Add to Claude" link.